**Q: A teammate left one of our RBAC groups mid-month but kept using Claude. When I filter the user analytics by that group, which day shows as their last activity?**

The last day they were active while still in the group. On the Claude API's List User Activity endpoint (`GET /v1/organizations/analytics/users`, Claude Enterprise plan), any `filter[]` narrows what feeds `last_activity_date`, the user's most recent UTC day with counted activity in the window: days that don't match the filter are ignored. So with `filter[]=rbac_group_id:{id}`, activity on days after they left the group does not move the date forward, which keeps it consistent with the other metrics on that row. The field is omitted while last-activity reporting is not enabled for your organization.